A finance analyst newly assigned to a foundry assumes that Tuesday's output means everything made from midnight to midnight. On a shop floor that is often untrue. The `time-config.md` file in the Claude for Manufacturing plugin says the production day often begins at the start of first shift, not at midnight. When the `onboarding` skill's time interview asks its four shift and day questions for a site, "When does the production day start?" is the one the file calls the single most consequential answer. It decides which day every number belongs to. The file describes these as questions that a supervisor answers instantly and an engineer guesses wrong.